**The Go tool runner wouldn't let me cache the whole `tool_result` block, so I'm thinking of moving this service to Java. That fixes it, right?**

Switching won't help, since both languages have the same gap. In Anthropic's Go and Java SDKs, the beta tool runner (the helper that runs tools when Claude calls them) cannot currently set `cache_control` on the outer `tool_result` block. The workaround is also shared: do it inside the tool's own function, on the inner text block that the function returns. In Go, set `CacheControl: anthropic.NewBetaCacheControlEphemeralParam()` on the `anthropic.BetaTextBlockParam` your handler returns. In Java, call `.cacheControl(BetaCacheControlEphemeral.builder().build())` on the `BetaTextBlockParam` builder and return it through `BetaToolResultBlockParam.Content.ofBlocks()`. You can stay in Go and get prompt caching on that text.